**Q: We removed our only SCIM directory from Claude, then connected a new one. Our child organizations still say invite-only. Do we just wait?**

Waiting won't change it. When a Claude parent organization loses its last connected directory or last SSO, affected child organizations switch to invite-only provisioning, where admins add users by invitation. Connecting a directory later doesn't switch the provisioning mode back automatically. A child organization admin must choose SCIM directory sync or just-in-time (JIT) provisioning again in their own organization's admin settings, under **User provisioning**, and each switched organization needs this done. The behavior is part of the multiple identity providers beta for parent organizations enrolled in centralized management, on Enterprise plans and Claude Platform.